**`attributionProject` in Git subfolders**

`attributionProject`, the Claude Code key that names a claude.ai Project for usage reports, has a special lookup in Git checkouts from v2.1.339. When Claude Code starts in a subfolder, a value in that subfolder's `.claude/settings.json` beats any value set in the checkout's root folder. With no value in the subfolder, Claude Code can take one from `.claude/settings.json` in the folders above, as far up as the root. Other keys don't work this way. On Linux and macOS, the files above the starting subfolder are skipped if a different operating system account owns the repository.